Luis, an HR coordinator whose company has a Claude Team plan, built a private onboarding workspace. He wants one colleague to review it now, twenty hiring managers to get it next week, and the entire company to have it eventually.

Classic Claude projects on Team and Enterprise plans support all three steps. Individual sharing adds a specific team member by email, which covers the reviewer. Bulk sharing adds multiple users at once using email lists, which covers the managers. Organization-wide sharing makes the project available to everyone, either when creating it or afterward, so as its creator Luis can open up his previously private project.

The last step can be blocked. If an Owner or Primary Owner disables public projects, organization-wide sharing is disabled both at creation and afterward. Projects on the new version (beta) can't be shared with other members at all.